If the last assistant turn in a Claude API request begins with anything other than a thinking block, the request is still served, but thinking is off. Prefill, where the developer writes the start of the response, has that outcome on models that accept it. Assistant turns that aren't prefilled begin with thinking on models such as Claude Haiku 4.5. These are the turn structure rules of extended thinking, the deprecated setting that uses `budget_tokens`.